**`worktree` (Claude Code settings.json)**

The `worktree` key configures how Claude Code creates and manages git worktrees, which are additional working copies of a repository. It applies to the `--worktree` flag, the `EnterWorktree` tool, isolated subagents, and background sessions. Its value is an object that accepts five sub-keys: `baseRef`, `symlinkDirectories`, `sparsePaths`, `bgIsolation`, and `location`. The key is unset by default. One sub-key is a special case: `location` is read only by the Claude Desktop app, v1.44121.0 or later, for SSH sessions.

```json
{
  "worktree": {
    "baseRef": "head"
  }
}
```